`shared/src/endpoints.ts` is the endpoint route map of the Canopy build plan, a specification for a JIRA-like app in the archived repository anthropics/riv2025-long-horizon-coding-agent-demo. It ties API routes to their request and response schemas through an exported `endpoints` object declared `as const`. Every entry has a `method`, a `path` and a `response` schema, and may add a `body` or `query` Zod schema. With only its first entry shown, the object reads:

```typescript
export const endpoints = {
  createProject: { method: 'POST', path: '/projects', body: CreateProjectSchema, response: ProjectSchema },
} as const;
```